# Worked example: moving off Claude Opus 4.5 on Claude Platform on AWS

A team calls `claude-opus-4-5` through Claude Platform on AWS, the Claude API operated by Anthropic and billed through AWS Marketplace. Claude Opus 4.5 is deprecated, so the team plans a move.

**Finding the deadline.** The platform follows the first-party Claude API's lifecycle schedule. The team reads the retirement date from Anthropic's model deprecations list.

**Listing candidates.** Besides the deprecated model, the platform offers these IDs:

- Opus: `claude-opus-4-6`, `claude-opus-4-7`, `claude-opus-4-8`, `claude-opus-5`, `claude-opus-5-5` and `claude-opus-5-6`
- Sonnet: `claude-sonnet-4-6`, `claude-sonnet-5`, `claude-sonnet-5-5` and `claude-sonnet-5-6`
- Haiku: `claude-haiku-4-5` and `claude-haiku-5-5`
- Fable: `claude-fable-5`, `claude-fable-5-1` and `claude-fable-5-2`

**Checking prompt sizes.** Context windows on this platform equal those of the first-party API, so the first-party per-model limits apply to each candidate.

**Checking retention.** The team prefers Claude Opus 5.6, which is a Covered Model. Covered Models require 30-day data retention unless the organization qualifies to use them under Zero Data Retention (ZDR). For an organization with a ZDR arrangement, the step before the first call is to ask its Anthropic account representative whether it qualifies. One that does not qualify can keep workloads needing ZDR on a model without the requirement.

**Changing the code.** The new model string is `claude-opus-5-6`, written as on the first-party API. Claude Code can carry out the migration with this command:

```text
/claude-api migrate this project to the latest Claude Opus model
```